Six developers at a software firm have spent months learning to build agents on Anthropic's hosted service. Their director has now decided to move the whole system onto company infrastructure, and one of them asks whether the team will have to learn a new way of building agents.

Anthropic says that developers using self-hosted Claude Managed Agents still build agents with the same core APIs as the hosted Managed Agents service. Managed Agents is a suite of composable APIs for building and deploying autonomous agents, and self-hosting is a new way to run it, in private beta as of November 12, 2026.

What changes is who operates the service. On the Claude Platform, Anthropic runs the infrastructure. When self-hosting, the firm operates the Managed Agents server, its database, and the workers where agents run their shell and file tools.